Doug Tallmadge, co-founder and CEO of the marketing execution platform Gradial, tied the company's expanding scope to improved reasoning in Claude Opus 4.6 and Opus 4.7. "Workloads that weren't feasible previously became possible," he explained. Anthropic's case study says enterprise environments with hundreds of component types, conditional brand rules across business units and highly custom content management system (CMS) architectures previously required heavy manual support and came within reach of agentic automation.